A quiz-show prep service keeps its own request counter as SDK middleware. After the team added backup models for declined questions, the counter shows one request per question even when a second model clearly answered.

Registration order explains it. A retry made by the client-side refusal fallback middleware (beta, in the Claude SDKs) passes through only the middleware registered after it. The counter was registered earlier, so it never sees retries. Moving the counter so that it comes after the fallback middleware makes each retry visible.

Placement matters for a second reason when the service calls Claude through a cloud platform. That platform's client rewrites requests, and the fallback middleware needs the request before the rewrite. Registering the fallback middleware on the client gives it the request at the right moment.